`allowManagedModsOnly`, in Claude Code's `sec-default` plugin, makes its decision from the tier that the CLI pins on a hooks module and ignores whatever the module says about itself. Plugins a person installs sit in the `user` tier, so a person's copy that borrows the name of an organization's mod remains a `user`-tier module and stays out. The same tier holds an organization's plugin that no list seats; such a plugin loses its module but keeps its command hooks.